**Q: I've replaced an EFS bucket before but never the encryption key. Is there a whole new procedure to learn?**

Very little is new. To replace the encryption key for Enterprise Frontier Safeguards (EFS, beta) on Claude Models on Google Cloud (Google managed), create another key and save it the same way you saved the new bucket, signed in as an admin. The warning you know from bucket replacement applies here too: the replaced key must stay working until it expires. Anthropic needs it for data already stored, so don't disable it just because the new key has been saved.